**CI check on cache reads fails with a three-message fixture**

*My unit test sends a tiny conversation to `claude-opus-5-6` with `cache_control={"type": "ephemeral"}`, appends a system message, and asserts `cache_read_input_tokens > 0`. It's always 0. Did the system message bust the cache?*

The system message isn't the culprit; the fixture is too small. Prompt caching in the Claude Messages API only applies once a conversation reaches the minimum cacheable prompt length. Below that threshold, both `cache_creation_input_tokens` and `cache_read_input_tokens` remain 0 even though `cache_control` is set, and they stay there until the conversation grows long enough. A zero in `cache_creation_input_tokens` on the first request fits this explanation: nothing was written, so there was nothing to read. Use a longer conversation in the test before asserting that an appended `role: "system"` message preserves cache hits.